How should an ECS task prove who it is when it calls Claude? It presents an AWS-signed OIDC identity token, which is exchanged for access to the Claude API. A Lambda function, an EC2 instance, or an EKS workload does the same, since any environment with AWS credentials can request the token. The recommended source of that token is the AWS STS `GetWebIdentityToken` API, and the exchange mechanism is called Workload Identity Federation (WIF).